Asking Claude for more interesting fonts appeared to affect more than the fonts. Anthropic observed that the instruction seemed to encourage the model to improve other aspects of the design too, and that typography on its own brought significant improvement. The spillover is worded tentatively, with "seems to encourage". The observation dates from November 12, 2025, in Anthropic's article "Improving frontend design through Skills".